**Q: The auto-update switch vanished from my `/plugin` Marketplaces screen and nothing updates anymore. What happened?**

Check your environment variables. Claude Code turns plugin auto-update off for every marketplace and hides the toggle when any one of these is set:

```
DISABLE_UPDATES=1
DISABLE_AUTOUPDATER=1
CLAUDE_CODE_DISABLE_NONESSENTIAL_TRAFFIC=1
```

A single one of the three is enough. If you need to keep that variable but still want plugins to update, add an override alongside it:

```
FORCE_AUTOUPDATE_PLUGINS=1
```

With the override set, those variables no longer switch plugin auto-update off or hide the toggle, and each marketplace follows its own `autoUpdate` value or its default.